Claude can pick up its own earlier reasoning in a multi-turn conversation if the application returns the thinking blocks, which hold that reasoning, along with the rest of the history. Each assistant turn should go back unmodified, just as it arrived from the Claude API. On models that run the prefix check (a test that nothing before a block was altered), the blocks found usable occupy context and are charged as input. The feature that sorts usable blocks from unusable ones is called preserved thinking.